**Our Java service has never used thinking at all. In what order should I change things for Claude Sonnet 5.6?**

Work through four steps, since Claude Sonnet 5.6 doesn't let you turn thinking off:

1. Send `thinking: {"type": "adaptive"}` in the request, or leave the field out. With adaptive thinking, the model decides when and how much to think.
2. Begin at `low` effort, set in `output_config`. Effort is the parameter that controls the amount of thinking.
3. Increase the output limit. It's `maxTokens` in Java and PHP, `MaxTokens` in C# and Go, and `max_tokens` in Python. Add about 16,000 for coding, agents and documents, or about 1,024 for classifiers, chat and support.
4. Update response handling for thinking blocks, which can arrive ahead of the text.